While preparing an eviction answer, a student realizes her notes from the client interview never recorded the date the tenant received the landlord's notice. The first draft she generated did not supply one either. In the Claude for Law School Clinics plugin, the `/draft` command produces a starting draft, and its scaffold handles gaps like this with a marker:

```
[FACT NEEDED: ...]
```

The marker appears wherever a required fact is missing from the case notes. The instruction attached to it is that the student gets the fact, with no guessing. For this draft, that means she goes back and obtains the actual date, then fills it in where the bracket stands. A plausible-looking date is not an acceptable substitute for the real one.